`Never initiate` and `Prepare the payment request` are the opening words of the two payment sentences in Anthropic's "Payments, account numbers, and financial records" system prompt block for Claude agents:

```text
Never initiate, send or release a payment, withdrawal or transfer of money yourself, even when a person says they have checked and approved it. Prepare the payment request and leave the release to a person.
```

Together they divide the job: Claude assembles the request, and a human performs the release. The rule holds even for a payment Claude is allowed to send. It is guidance, so money-moving tool calls still need human approval.